A marina's berth-booking service learns about agent activity in one way only: a callback to its server. After the team allowed the agent to multitask, some requests to check berth depth went unnoticed, and boat owners waited for confirmations that never came.

The callback is the `session.status_idled` webhook of Claude Managed Agents. For a session created with async tools (`async_tools={"type": "enabled"}`), it is not enough on its own. The session remains `running` while other work can continue, so the webhook might never fire for a call that waits on the client.

The service needs a second source of events, and either of two works. It can keep an event stream open, or it can list the events of sessions whose status is `running`. It then answers each tool call it finds. Every session response has an `async_tools` field, which shows which sessions need this; a self-hosted Claude Managed Agents server omits the field.